**Operator service account after customers are linked**

The operator service account of a Linked billing app (Claude Platform, beta) should be treated carefully once customers are linked, because it is the only account that can bill them. Archiving it halts all billing as your app. Replacing it with a different service account has a narrower effect: customers' OAuth tokens stop billing.